**Q: I noticed that OG Ads Manager mentions websites. Can it actually build or deploy a site, and where would the site live?**

It can, through the plugin's ai-server component, which covers websites hosted on Opus Growth AI Server. The Claude marketplace listing for OG Ads Manager describes building, editing and publishing sites on the user's own hosting server. It also names deploying a zip, rebuilding Next.js or Vite sites, and handling redirects, blocked paths and headers. Website changes follow the plugin's general rule as the listing states it: a change returns a preview first and applies only after you confirm.